Trade-in appraisals at a car dealership take several minutes. The sales assistant gains the appraisal tool only after a customer uploads photos and loses it once a request is filed. The developer fears that an appraisal still in progress will be orphaned.

Mid-conversation tool changes work with async tools on the Claude Messages API. A custom tool defined by a `tool_addition` block can have async calls: answer the call with a running result (`status: "running"`) and send the valuation later as a late result. The call still accepts late results after a `tool_removal` block withdraws its tool.

The wait tool, which Claude calls when it has nothing else to do or say until a result arrives, needs more care. In any request with a running or late result, it must be available after the last message, or the request returns a 400 error.